Lena, a junior developer, asked the MCP Inspector web client to test how her server's JSON description is hosted. The report came back nearly empty, with most rows skipped.

The explanation is in the **Document** group of **Server Card Hosting Checks**, available since Inspector 2.21.0. A Server Card is the static JSON document describing a remote MCP server, and this group runs four checks on it: Reachable, Schema, Media type and HTTPS. Reachable wants a 2xx response to a plain `GET`. If the answer is `400`, `404`, `405`, `406` or `410`, the Inspector concludes that no card is offered and skips the rest.

Lena should confirm the address she entered. **Check** in the import dialog tests a URL exactly as typed and does not try `<url>/server-card`, so it needs the card's URL.